**Each customer brings their own key. How do I pass it per call?**

*One shared Claude client, and today we overwrite `X-Api-Key` on each request. Upgrading to the SDKs for `2026-10-21` soon.*

That override stops replacing the client's key. In Python, TypeScript, Go and PHP, both keys would go out. Set the request's `Authorization` header to `Bearer ` plus the customer's key instead:

- **Python:** `extra_headers={"Authorization": f"Bearer {other_key}"}`
- **TypeScript:** ``headers: { Authorization: `Bearer ${otherKey}` }``
- **PHP:** `'extraHeaders' => ['Authorization' => "Bearer {$otherKey}"]`
- **Ruby:** `extra_headers: {"authorization" => "Bearer #{other_key}"}`

Go has a dedicated option, so pass `option.WithAPIKey(otherKey)` with the request. In Ruby too, use `"authorization"` rather than `"x-api-key"`.